# Design Note: Validating Stored Server Tool Blocks for the Claude Messages API

The Claude Messages API is stateless across turns, so our Python service stores conversation blocks and sends them again in `messages`. This note describes the checks we run on blocks from server tools before reuse.

**Calls.** A server tool call is a `server_tool_use` block with `id`, `input` (an object) and `name`. The ID must match `^srvtoolu_[a-zA-Z0-9_]+$`, and seven names are valid.

**Errors.** Web search and web fetch each define their own `error_code` values, so we keep two sets.

```python
SERVER_TOOL_NAMES = {
    "web_search", "web_fetch", "code_execution", "bash_code_execution",
    "text_editor_code_execution", "tool_search_tool_regex",
    "tool_search_tool_bm25",
}

ERROR_CODES = {
    "web_search_tool_result_error": {
        "invalid_tool_input", "unavailable", "max_uses_exceeded",
        "too_many_requests", "query_too_long", "request_too_large",
    },
    "web_fetch_tool_result_error": {
        "invalid_tool_input", "url_too_long", "url_not_allowed",
        "url_not_in_prior_context", "url_not_accessible",
        "unsupported_content_type", "too_many_requests",
        "max_uses_exceeded", "unavailable", "content_too_large",
    },
}

def valid_error(content):
    return content["error_code"] in ERROR_CODES[content["type"]]
```

Keying on `type` catches mismatches that a merged set would hide. A search error with `url_not_allowed` is invalid because that code belongs only to the fetch list, and a fetch error with `query_too_long` is invalid for the opposite reason.

**Fetch results.** The `content` of a `web_fetch_tool_result` block is either the error object above or a `web_fetch_result`. For the latter we require two fields: the inner `content`, which is a `document` block holding what was fetched, and `url`, the address of the fetched content. We accept a missing or null `retrieved_at`, because that ISO 8601 retrieval timestamp is optional.